**Unexplained missing `auto mode server check` line**

The `auto mode server check` line reports whether auto mode's server-side review reached a session on a Claude Code self-hosted runner. If the line is missing and none of the checks finds the cause, report an issue and include the session's ID. Those checks cover auto mode and v2.1.341 or later, proxy or gateway rejections, file descriptor 3 in any wrapper script, and `[runner:warn]` lines. Self-hosted environments are in public beta on Team and Enterprise plans, and the line's wording can change in any release.